Legacy ZDR names a Zero Data Retention (ZDR) arrangement for the Claude API. Once the API response is returned, Anthropic keeps neither the prompt nor the response, with exceptions where storage is needed to comply with law or combat misuse. Real-time safeguards are part of Legacy ZDR. Automated safety monitoring, meaning systems that look for misuse patterns across many requests, is not.